**Decision guide: finding a source for a hard-to-get metric**

The report-builder skill in Anthropic's Small Business plugin (repository anthropics/knowledge-work-plugins) maps each metric to a connector. Some metrics exist in only certain systems, and these cases show where to look.

**If the report needs item-level cost of goods sold or inventory valuation,** check for NetSuite. The skill describes it as common among larger small businesses, and it serves those two figures as well as all the QuickBooks metric families, using `ns_runReport` and `ns_runCustomSuiteQL`.

**If the report needs account balances over time or vendor bill detail,** check for Ramp. It carries real business and treasury balances with history, bill detail and natural-language spend analytics. Keep to reads: approving, rejecting or marking a bill ready to sync is work for the `ap-processor` skill.

**If the ledger is Zoho Books and the owner wants profit,** no P&L, cash-flow or aging endpoint is available. Report invoiced revenue minus recorded expenses, labelled as such, or obtain a true P&L from the Reports export. Payroll expense needs the payroll connector (`month-end-prep` Step 5a) or an export.

**If no connector covers the metric,** use an uploaded file. The skill ranks this as a first-class mode because a large share of owners have tool sprawl and no clean connector. Claude is told to:

1. Ask directly: "Export your sales report for the period and drop it here."
2. Accept CSV or XLSX and match header columns to the spec's metrics.
3. Name an absent column instead of silently dropping the metric, for example "there's no cost column, so I can't compute margin".
4. Store the column mapping in the saved spec for reuse.

A file-based report delivers the same chat summary and workbook as any other.